Producing frontend designs from specs, running research with a consistent methodology, writing documents to a team's style guide and orchestrating processes with multiple steps are all workflows that repeat. According to Anthropic, repeatable work of this kind is where a skill, a set of instructions for Claude packaged as a simple folder, is powerful. All four examples come from the introduction of the "Complete Guide to Building Skills for Claude."